**Q: My Agent SDK prompt clearly says commit messages look like `PROJ-142: fix login redirect` with no trailers. Surely that's enough, and I don't need to change any settings?**

It isn't enough, because your prompt is not the only instruction Claude receives about that commit. Claude Code adds built-in context to the conversation, and that context still tells Claude to end each commit message with a `Co-Authored-By` trailer. The result is two conflicting instructions for one commit.

The rule to follow: when your agent supplies its own version of some guidance, turn off the piece of built-in context that covers the same thing. In this case, set `attribution.commit` to an empty string through the `settings` option to remove the trailer.